When a KMS key belongs to one of your customers, tie it to the user profile that represents that customer as you register it with the Claude API. The tie is permanent, and it restricts the key to Workspaces carrying that identical user profile. To create it, send the profile's ID in the `user_profile_id` parameter of `POST /v1/organizations/external_keys`.

```json
"user_profile_id": "uprof_01SDCCSbTxrXDpWc1phhtcfK"
```